The `fto-triage` skill, in the ip-legal plugin of Anthropic's claude-for-legal repository, gives a first look at potentially blocking patents for freedom to operate (FTO). When no patent database is connected, it tells Claude to write a fixed statement opening "No patent database search was run." That statement says the triage hit no corpus: Solve Intelligence Patents, USPTO Patents Full-Text, EPO Espacenet, Google Patents, PatSnap or any other. It requires a structured search across the jurisdictions in scope before any launch decision relies on the triage, and limits the analysis to patents and applications the user named or that came up in conversation. Claude then continues to the claim chart.